**Adding Apify scraping to an existing application**

An application already written in Python or JavaScript/TypeScript can gain web scraping, automation or data extraction capabilities by being integrated with Apify. The package used for that integration is `apify-client`. Within the Apify plugin listed in the Claude marketplace, the skill responsible for this work is `apify-sdk-integration`.